**About an hour or longer**

About an hour, or longer, can pass before certain admin changes apply in a Claude Team or Enterprise organization, and Claude retains its earlier access during the wait. Anthropic gives this figure for two actions by an Owner or Primary Owner. One is editing the App access lists, which allow or block apps. The other is switching off the beta feature those lists govern, computer use.